**School type in `/law-student:cold-start-interview`**

The `/law-student:cold-start-interview` skill, which sets up the law-student plugin in Anthropic's claude-for-legal repository, includes a question about school type with four options: T1, T2, T3 and T4. The answer calibrates difficulty in the skills that run later, specifically the drill skills and the exam-forecast skill. The skill states that the school's name isn't needed for this, so the question covers only the type.